**Sorting rejected one-turn reminders in an error log**

An application that logs Claude API validation failures can group one family by its suffix, `(clear_at: 'next_user_message')`. Messages ending that way mean a one-turn reminder carried something forbidden. A non-text block yields `a turn-scoped system message supports text blocks only`. Setting `output_config` yields `output_config is not permitted on a turn-scoped system message`. Both use a message path like `messages.3`. A cache breakpoint yields `cache_control is not permitted on a turn-scoped system message`, with a block path like `messages.3.content.0`. These checks apply to turn-scoped system messages, in beta under `mid-conversation-system-clear-at-2026-08-21`.